Who accepted a risk, who marked a control as Failed, and who edited an attestation unexpectedly are questions that an organization on Claude Platform can turn into automatic alerts. The raw material is the set of activities that the Compliance API Activity Feed records, so the Compliance API must be enabled first. Those activities then need to be sent to and kept in a SIEM (security information and event management) system. With that pipeline running, Anthropic's sample Security posture detection rules supply the alert logic.